The chatbot for a ski resort never tells guests which lifts are open. Its developer defined a `get_lift_status` function as a tool, yet the Claude API response holds a `tool_use` block and no lift information.

That block is Claude's request to call the tool, and for a user-defined tool the application does the calling. Handling it takes three steps:

1. Run `get_lift_status` with the input that Claude provided in the `tool_use` block.
2. Send the function's output back in a `tool_result` message.
3. Continue the conversation with another request, so that Claude can answer the guest using the lift data.

The developer's code had stopped before step one. If the function fails, the result still goes back, with `"is_error": true` and an informative message. Several `tool_use` blocks in one response have their results returned together in a single `user` message.